# Test plan for a module that swaps in Claude compaction summaries

The module under test sends on-demand compaction requests to the Claude API (beta `compact-2026-09-04`) and replaces conversation history with the signed `compaction` block that comes back. Each case lists a situation and the behavior to assert.

**Responses without a summary**

1. *A 200 with empty `content`.* The module reads `stop_reason` before searching for a block and leaves history intact. A block appears only when the summarization call finishes normally with text and no tool call. Accounting still records the call from `usage.iterations`, because it is billed; usage is zero when no call could be made.
2. *`stop_reason` is `"refusal"`.* The request was declined. The module logs the policy category from `stop_details` and continues unsummarized.
3. *`stop_reason` is `"end_turn"`.* No text came back. The conversation continues, and compaction can be attempted later.

**Outgoing requests**

4. *Round trip through storage.* The reloaded block equals the returned one. An altered `signature` or `content` draws 400 `compaction_signature_invalid` or `compaction_content_mismatch`, and an added field such as `citations: null` draws a 400 validation error ending in `Extra inputs are not permitted`.
5. *Ordering.* No summarized message sits ahead of the block, which would cause 400 `compaction_block_misplaced`.
6. *Empty history.* The module skips compaction until a `user` or `assistant` message exists, avoiding 400 `compaction_nothing_to_summarize`.
7. *Second compaction.* Only the newest block is sent, since multiple blocks return a 400.
8. *Pending tool call.* When the final `assistant` turn has an unanswered tool call, its results go out before compaction, or the API returns a 400.
9. *Preserved thinking.* On a model with preserved thinking, a 400 saying a thinking block is `bound to a different conversation` marks a failed prefix check. The module handles the error, then compacts.